A board-game rules assistant shares one Claude client across all of its chats. The developer wants each chat's requests labeled together in her traces, without building a freshly configured client by hand for every player.

In the Anthropic Python SDK, `with_options()` returns a copy of the client, which suits a per-chat setting. She adds the OpenTelemetry option `conversation_id`, which links several calls into one conversation:

```python
message = client.with_options(
    open_telemetry={**client.open_telemetry, "conversation_id": "conv_42"}
).messages.create(
    model="claude-opus-5-6",
    max_tokens=1024,
    messages=[{"role": "user", "content": "Can I trade on my first turn?"}],
)
```

The `**client.open_telemetry` part is what preserves her configuration. `with_options()` replaces the whole `open_telemetry` option instead of merging into it, so starting from the current value keeps settings such as content mode. The ID is exported in both content modes, so it must hold no personal data or secrets.